**The short life of a message thread**

On the Claude API's Messages API, a message thread holds a conversation on the server so that each later request carries only its new messages. The feature is in beta and needs the `message-threads-2026-08-12` header. This passage follows one thread from its first request to its removal.

*Creation.* A request with `"thread": {"type": "create"}` starts the thread. Three things are kept: the conversation as the API sends it to the model, the `system` and `tools` values of that create request, and a fingerprint of the fixed fields, meaning the fields that have to stay the same from turn to turn. Files are an exception to the idea that the thread holds everything. It records references to them and makes no copies.

*Use.* Every continue request is compared with the fingerprint. When a fixed field has a different value, the response is a 400 error with the code `thread_fingerprint_mismatch`, and its message lists the fields at fault. Only a new thread can carry a new value. Throughout this period the application has to keep each file in the conversation available, because the thread depends on the originals.

*Removal.* The thread sits in memory under encryption with a server-managed key and never reaches durable storage. The API deletes it at most 1 hour after the last time it was used. An application can't delete it sooner, and it can't list or read threads either, since no API exists for those operations.

Despite that short stay, message threads are not eligible for zero data retention (ZDR). An organization that uses them keeps its use of other ZDR eligible features unchanged.

Four platforms offer threads: the Claude API, Claude Platform on AWS, Claude Models on Google Cloud (Anthropic managed), and Claude in Microsoft Foundry.